**Contextual Embeddings: measured effect on retrieval failures**

Contextual Embeddings, the technique of adding relevant context to each document chunk before embedding it, reduced the top-20-chunk retrieval failure rate by 35%. Anthropic reported this figure in the Claude Cookbook guide "Enhancing RAG with contextual retrieval," published September 13, 2024. The 35% is an average across all of the data sources that Anthropic tested, not the result for one particular dataset, and it applies to retrieval of the top 20 chunks.